# Walkthrough: a Pressmaster session from interview to schedule

Pressmaster, a platform built on Claude for producing thought leadership, keeps its user workflow deliberately simple. There are four steps.

1. **Complete a short interview.** Interviews are one input to the Twin, Pressmaster's personalized knowledge model of the user. The Twin also grows from voice recordings, uploaded materials and every interaction with the platform.
2. **Review the drafts.** To write them, Claude reasons across the Twin, matching the user's facts and their specific angle on those facts.
3. **Approve.**
4. **Schedule.**

According to Anthropic's case study, a 10-minute interview session produces what a traditional engagement of one to three weeks used to produce: long-form pieces plus native content for multiple channels. The case study reports a 90%+ cut in production time, and CEO and co-founder Raoul Plickat put the figure at well over 90 percent.

**An individual user.** One user described in the case study works on the technology side of wealth management. He had opinions on regulatory shifts and emerging trends but no consistent way of publishing them. With Pressmaster he logs in once a week, completes a short session, and has content across his channels within minutes.

**An operator serving clients.** Freelancers and agencies run the process on behalf of others. They send interview prompts, collect the insights, and let the system take care of generation and repurposing. Working this way, independent operators managed 15 to 25 clients each and teams of three handled as many as 50, according to the case study, which notes that this work had not previously been economically viable.